When Claude taps something in a simulator through Claude Desktop's built-in iOS Simulator tools, an administrator can see that action in Claude Code's OpenTelemetry export, provided Claude Code is at v2.1.213 or newer. Gaps are expected: a simulator tool call that Claude Code rejects sends nothing of this kind, and some other calls don't either. The record to search for is the event named `claude_code.host.mobile_simulator.action`, whose `event.name` value is `"host.mobile_simulator.action"`.